**`continuation_only`: server tools already ran**

`continuation_only` is the fallback credit (beta) reason that Claude Platform gives when server tools ran before a refusal and the retry didn't continue the response. Adding the refused `content` to the retry redeems the token, provided the 5 minutes haven't passed. The redemption mode matters when a token must continue the response and the retry doesn't: `strict` returns a 400 error, while `best_effort` serves the request, which runs the server tools again and bills them again.